The pre-delivery cross-check in the `material-contract-schedule` skill (corporate-legal plugin, anthropics/claude-for-legal) requires a VDR cite on every entry of the material contracts schedule. A VDR cite is a reference to the document's place in the virtual data room, and it is there so that buyer's counsel can find the underlying document. In the skill's schedule template the cite appears as the last line of an entry:

```markdown
1. [Agreement Title], dated [date], between [Target] and [Counterparty].
   [Brief description if the format calls for it.]
   [VDR: path]
```